**Where to look when the status line doesn't show**

An administrator who has set up a status line in Claude Desktop on third-party (3P), such as a budget line above the message box in the Claude and Code tabs, may find that nothing appears on a user's device. Troubleshooting starts on that device: open the logs directory, find `main.log`, and search it for the key name `sessionStatusLine`. Expect entries about what went wrong, but not the text the status line program produced, because Claude Desktop leaves the program's output out of them.